A senior estimator training an apprentice wants to show how a drawing of a mounting plate becomes a model whose numbers can be traced and checked.

The CAD adapter of the Claude for Manufacturing plugin lists six create-from-scratch operations for `rfq-to-quote` step 7. Create sketch takes dimensions from the drawing, each with its view and zone. Extrude forms the stock and the main prismatic shape. Hole / cut makes through, blind or counterbored features such as a bore or a pocket. Fillet takes an edge set and a radius, and the edges are read back to confirm that the right ones took it. Chamfer takes an edge set and a distance; a "break all edges" note becomes a chamfer set cited to that note. Read back returns bodies, bounding box and volume, which are checked against a hand calculation from the drawing.